**The compaction summary: finished tickets as short records**

A compaction summary is the message that replaces the conversation history when `compaction_control` fires on `client.beta.messages.tool_runner` in the Anthropic Python SDK (0.74.1 or later). In the Claude Cookbook tutorial of November 24, 2025, the summary cut each finished support ticket down to its issue, category, priority, team, status and a one-line description of the response. Full tool results and the drafted response text were not kept. The tutorial covers SDK-based compaction, and server-side compaction is recommended for Opus 4.6.